# Control flow inside programmatic tool calling

Programmatic tool calling is a Claude API feature in which Claude writes code that calls your tools from inside a code execution container. It requires the code execution tool at version `code_execution_20260120` or later and a supporting model such as `claude-opus-5-6`. Claude Haiku 4.5 accepts those tool versions but does not support the feature. Because the calls happen in a script, ordinary Python logic decides what gets called and what gets reported. Three patterns show this.

**Stopping early.** A loop can end once its success criterion is met. Here, endpoints after the first healthy one are never checked.

```python
endpoints = ["us-east", "eu-west", "apac"]
for endpoint in endpoints:
    status = await check_health({"endpoint": endpoint})
    if status == "healthy":
        print(f"Found healthy endpoint: {endpoint}")
        break
```

**Branching on an earlier result.** One tool's answer can determine which tool runs next. A file whose size is under 10000 is read whole, and any other file is summarized.

```python
path = "/tmp/example.txt"
file_info = json.loads(await get_file_info({"path": path}))
if file_info["size"] < 10000:
    content = await read_full_file({"path": path})
else:
    content = await read_file_summary({"path": path})
print(content)
```

**Filtering output.** A large result can be reduced before it reaches the model's context. This script prints only an error count and the last 10 error lines.

```python
server_id = "srv-01"
log_text = await fetch_logs({"server_id": server_id})
errors = [line for line in log_text.splitlines() if "ERROR" in line]
print(f"Found {len(errors)} errors")
for error in errors[-10:]:
    print(error)
```

After every tool call has been answered and the script finishes, the response carries a `code_execution_tool_result` block. Its `tool_use_id` is the `srvtoolu_` ID of the code execution, and its `content` is a `code_execution_result` object with `stdout`, `stderr`, `return_code` and `content`. The printed text appears in `stdout`.